The valuation charts required by the initiating-coverage skill (equity-research plugin, Anthropic's financial-services repository) occupy numbers 28 to 34 in its Task 4 chart index. DCF stands for discounted cash flow, and comps are comparable companies.

- chart_28: DCF sensitivity heatmap
- chart_29: DCF valuation waterfall
- chart_30: trading comps scatter plot
- chart_31: peer multiples comparison
- chart_32: valuation football field
- chart_33: price target scenarios
- chart_34: historical valuation multiples

Two of the seven, chart_28 and chart_32, are also marked mandatory.